An integration can connect Claude to outside events in several ways. It can start a new cloud session, or it can sit idle until something polls it. A third way is to push the event straight into the Claude Code session that is currently running. If you want a chat message or CI result to show up in the session you have open, that third behavior is the one you need, and Claude Code provides it through channels, a research preview feature built on MCP servers.